To learn which hosts a Claude Tag domain entry covered once it was added or edited, open its Activity Feed event: `ccr_agent_proxy_rule_created` for an addition, `ccr_agent_proxy_rule_updated` for an edit. The entry's hosts are in the field named `hosts`. One exception leaves that field with no values: an organization that has a customer-managed encryption key, or where the check for one couldn't be made. The Claude Tag API is a beta limited to Claude Enterprise organizations.